**Q: I'm on Claude's Free plan. I figured the desktop and phone apps were only for paying customers, and that chats stay on whichever device I started them on. Right?**

Neither is the case. The Claude apps are available on every plan type: Free, Pro, Max, Ultra, Team and Enterprise. That covers the web, desktop and mobile apps, so a Free account can use all three. Your conversations, projects, memory and preferences also sync across all your devices, on the condition that you are signed in. A conversation that you begin in the browser at your desk will be there in the mobile app when you sign in on your phone.